A tutoring app assembles every Claude request from current settings: beta headers from a flag service, the student's user profile, and history that it tidies before sending. The developer now wants to continue lessons that stop midway.

Resumable Messages, a beta of the Claude Messages API (header `resumption-2026-10-08`), continues a turn with a resumption token, and the resuming request must match the original. Besides appended blocks and the token, only `max_tokens`, `stream`, `server_timeout_minutes`, `service_tier`, `thread`, `cache_control` (not its top-level value on a thread continue request), `thinking.block_binding`, and `mcp_servers` authorization tokens can differ.

All other fields, the beta headers, the user profile, and the complete blocks stay the same. The exceptions are the latest `container` ID and the changes documented for Resumable Messages with other features and for refusals and fallback. The app should therefore save the original request and skip its tidying step.